**Worked example: citing candidate causes for a stopped machine**

The breakdown-diagnosis skill in Anthropic's Claude for Manufacturing plugin has a citation rule that governs how Claude presents candidate causes, meaning the possible explanations for a failure. Suppose that a machine has stopped, its panel shows a fault code, and Claude has three candidates to put in front of the technician.

**Candidate one comes from past repairs.** A close-out note, the prose a technician writes on finishing a maintenance work order, reads: "Bearing was hot, replaced, coupling was misaligned again." If Claude proposes coupling misalignment, the rule requires it to attach the specific evidence, including the number of each prior work order it relied on. The technician can then read what was actually done last time and need not take a ranked list on trust.

**Candidate two comes from the fault code.** The skill directs Claude to find the displayed code in the manufacturer's own troubleshooting tree in the manual. The citation for this candidate is the page of the manual where the match appears.

**Candidate three has nothing behind it.** No note, sensor reading, history record, photo or manual page supports it. The rule does not have Claude drop it, since the skill holds that an experienced hunch is worth stating. Claude lists it, labels it as a guess, and marks it as reasoning rather than evidence.

Reading the finished list, the technician can tell which of the skill's five evidence sources stands behind the first two candidates, and can see that the third came from none of them.